**Whose name is on the work Claude does with your tools?**

Yours. If you ask Claude in a Slack channel for something that needs your email or calendar and you approve that use, what Claude does is recorded under your name. Your permissions set the limit as well, since Claude can't reach anything your account can't. Both points describe tasks run with personal connectors, the term Claude Tag (Claude in Slack) uses for tools on your own claude.ai account, as opposed to the Claude Tag connectors an admin attached to the channel.